Four mistakes break a hand-written tool loop for the Claude Messages API. Exiting on `pause_turn` ends it too soon, and so does exiting on `compaction` when `pause_after_compaction` is set. Executing tools on any stop other than `tool_use` is the second error. The third is saving only part of the assistant turn, which can lose the `tool_use` blocks; the whole `response.content` has to be appended. The last is a `tool_result` lacking the matching `tool_use_id`. Both the decision to continue and the decision to run tools come from one response field, `stop_reason`.